A podcast producer is filling in the top of a new mail-handling file and is unsure which settings identify it, which one shows on screen and which one turns it on.

The listener-creator skill in Anthropic's Email Agent Demo gives a template for listeners, the TypeScript files that react to email events. Each one exports a `config` typed `ListenerConfig`:

```typescript
export const config: ListenerConfig = {
  id: "unique_listener_id",
  name: "Human Readable Name",
  description: "What this does",
  enabled: true,
  event: "email_received"
};
```

The `id` should be unique and descriptive. The `name` is human-readable and is used for UI display. The `description` is optional but helpful. Setting `enabled` to `true` makes the listener start enabled, and `event` names the event type that triggers it.